**Worked example: one company adopts generally available MCP tunnels**

Consider a hypothetical company on Claude Enterprise that runs several MCP (Model Context Protocol) servers in its private network. An administrator there reads Anthropic's entry in the Claude changelog, titled "MCP tunnels are now generally available on Claude Enterprise", and works out what it means for the company. An MCP tunnel is the link that connects Claude to such private servers.

First comes eligibility. Anthropic does not make tunnels available to HIPAA-ready organizations. This company is not one, so the restriction does not apply to it.

Access is the next matter. The administrator contacts the company's Anthropic account team, which is how Anthropic says an organization gets access to MCP tunnels.

The work then passes to the company's infrastructure team, which runs the tunnel software inside the company's network. Once that software is running, the company's members use the private MCP servers as custom connectors.

Suppose also that the company set up a tunnel earlier, during the research preview that preceded general availability. Anthropic's wording on this case is exact: "Research preview tunnels keep working but do not move over automatically." For the administrator this has two consequences. The older tunnel continues to function after the general availability announcement, and it remains a research preview tunnel, since nothing transfers it automatically to the generally available MCP tunnels.